Four prerequisites apply to Enterprise Frontier Safeguards (EFS) onboarding in the standard flow on Claude Platform:

- **Setup:** the platform's organization is set up to offer EFS.
- **Eligibility list:** the platform has the newest version of Anthropic's list.
- **Matching script:** the Anthropic account team has supplied the script and its instructions.
- **Credential:** the platform has a credential for onboarding calls, from the organization that carries its customers' traffic, with the Developer role or higher.